Emeka's local clone of a GitLab project has two remotes, the team's main repository and his personal fork. He has finished a change on a brand-new branch and wants Claude to take it through review and follow-up fixes.

Claude Code's `/ship` command does that job: it opens a pull request (GitLab calls it a merge request) if the branch lacks one, and Claude reviews the change and works on feedback and failing checks. `/ship` can normally push the branch as well, but Emeka's setup is an exception. In a GitLab, Bitbucket, or Azure DevOps clone with more than one remote, the developer pushes a new branch personally before running `/ship`.

So Emeka pushes his branch from his shell first, then types `/ship` in his Claude Code session. These three hosts need Claude Code v2.1.348 or later and git 2.38 or later.